**Japanese companies' talks on AI adoption in Tokyo**

Choosing models with business-task benchmarks in a continuous eval (evaluation) loop was Nomura Research Institute's scheduled topic. A shift from "AI-assisted" to "AI-delegated" development belonged to CyberAgent / MG-DX, while the move toward human-on-the-loop, AI-native software development was Mercari's subject. Building an AI-native engineering organization was the theme for Mizuho Financial Group. The talk beginning "Rebuilding SaaS for AI" came from freee, and "Rakuten's AI-nization: Autonomy × empowerment" from Rakuten Group. All six were marked as presented in Japanese on the agenda of Anthropic's Code with Claude event in Tokyo.